# Decision Guide: incidents, extensions or doctor in the incident.io Plugin

The incident.io plugin for Claude includes three skills that are easy to tell apart by asking what the request is about and whether anything should change.

**Is the request about an incident?** Use `incidents`. This skill covers both reading and changing incidents in incident.io: their status, severity, roles, fields, updates and channel messages, and the AI investigation. Its description says to use it whenever you are working with an incident in any way.

**Is the request about giving incident.io's agents your own knowledge or tools?** Use `extensions`. In incident.io, extensions come in two kinds: plugins of skills, and connectors, which are MCP servers or HTTP APIs. Together they supply incident.io's agents with an organisation's own knowledge and tools. The skill sets extensions up, explains them and troubleshoots them.

**Is the request about whether the setup is healthy?** Use `doctor`. It reviews the health of the organisation's incident.io agent estate, a term that takes in plugins, skills and connections. The result is a statement of what to fix. The skill does not fix anything itself.

The line between the last two matters when a plugin is involved, since both skills touch plugins. A health review that says what needs fixing belongs to `doctor`, while setting up, explaining or troubleshooting an extension belongs to `extensions`.